**Q: The dcf-model skill in Anthropic's financial-services repo always builds with Python and openpyxl, even inside an Excel add-in, correct?**

No, the tooling depends on the environment. Inside Excel (an Office Add-in, or Office JS, environment), the Discounted Cash Flow skill tells Claude to use Office JS directly and not Python/openpyxl. Formulas go in like this:

```js
range.formulas = [["=D19*(1+$B$8)"]]
```

Styling uses `range.format.*`, and derived cells are set through `.formulas`, never `.values`. Excel calculates natively there, so no separate recalculation step is needed. Python/openpyxl is for generating a standalone .xlsx file with no live Excel session, and in that case `recalc.py` must run before delivery. The skill's examples mostly use openpyxl and are meant to be translated into Office JS calls when working inside Excel.